**Q: Am I remembering right that Nimble's Web Expert skill has eight search modes, and that geo and location are listed separately?**

Yes on both counts. The Web Expert skill in the Nimble plugin for Claude runs web searches across eight focus modes, and geo and location each appear as a mode of their own. The complete list is general, coding, news, academic, shopping, social, geo and location. Searching in these focus modes is one of the Web Expert's abilities, alongside extracting content from a URL, mapping a site to discover its URLs and bulk-crawling website sections.